**A separate `cache_control` marker for the system prompt**

A `cache_control` marker, which shows the Messages API where a portion of text to cache ends, can be placed on the system prompt itself when that prompt never changes. This works alongside automatic caching, the mode in which `cache_control` is also passed at the top level of `messages.create()` and the API moves a marker to the end of each request. The system prompt keeps its own fixed marker, and automatic caching looks after the conversation that comes after it.